**Two helpers working on the same feature**

Callum, a game developer, has Claude Code split a feature between two background helpers. One studies the save-file format and the other reviews the loading code. He wonders whether the first can tell the second what it found, or whether everything must travel through his main conversation.

The helpers are subagents: isolated workers that Claude spawns, each with its own context, each returning a summary to the conversation that spawned it. In Claude Code, subagents can also message each other, on one condition. Claude must have named them when it spawned them.

For Callum, the thing to check is whether both workers received names at spawn time. If Claude named them, the one studying the save format can message the one reviewing the loader.